**`safeguards_storage` and `transcripts_storage` in a detach**

`inference_data_privacy.safeguards_storage` and `inference_data_privacy.transcripts_storage` are the two workspace storage fields that can name a customer-owned Amazon S3 bucket under Enterprise Frontier Safeguards (EFS, beta). Setting each field that names the bucket to type `internal` through the Admin API detaches it. One request can carry both. This Python SDK example also enables Anthropic Human Review, since Anthropic might refuse a detach that leaves it off:

```python
client = anthropic.Anthropic()

client.beta.organization.workspaces.update(
    "wrkspc_01JwQvzr7rXLA5AGx3HKfFUJ",
    inference_data_privacy={
        "safeguards_storage": {"type": "internal"},
        "transcripts_storage": {"type": "internal"},
        "human_review": {"type": "enabled"},
    },
    betas=["efs-2026-10-01"],
)
```